A data journalist extending a Claude Managed Agents app reuses her approval code for a chart-drawing tool the app defines itself, and the API answers with a 400. Custom tools take results, not confirmations. A custom tool call is answered with a `user.custom_tool_result` event keyed by `custom_tool_use_id`, and sending `user.tool_confirmation` for a custom tool id is a 400.

The assistant-ui × Claude Managed Agents quickstart in anthropics/claude-quickstarts shows the pattern with its custom `show_chart` tool. The quickstart's controller answers `show_chart` automatically the moment it renders, with no click needed from the person chatting. If the browser tab closes in the middle of a turn, the answer is only delayed: it goes out the next time the session is opened.